After halting a bulk grading run on Claude, Arjun, who builds software for a tutoring service, has been counting outcomes in a spreadsheet and gluing together a link to the output by hand. Both pieces are already in the reply he received.

The beta Cancel a Message Batch endpoint of the Claude API returns the batch object, and its example response includes:

```json
"request_counts": {
  "canceled": 10,
  "errored": 30,
  "expired": 10,
  "processing": 100,
  "succeeded": 50
},
"results_url": "https://api.anthropic.com/v1/messages/batches/msgbatch_013Zva2CMHLNnXjNJJKqJ2EF/results"
```

`request_counts` holds five counts: `canceled`, `errored`, `expired`, `processing` and `succeeded`. `results_url` follows the form `https://api.anthropic.com/v1/messages/batches/{message_batch_id}/results`. The counts are totals, so Arjun still checks the individual results within the batch to see which requests were canceled.